**Parsing order for structured outputs on the Claude API**

Structured outputs, the Claude API feature that has a response follow a schema supplied with the request, come with an ordering rule for client code: inspect `stop_reason` first and parse second. A refusal outranks the schema. When a 200 response carries `stop_reason: "refusal"`, whatever came back might not conform, so the parser should not assume the shape that was requested.

```json
{ "stop_reason": "refusal" }
```